**Two automatic behaviors compared: interleaved thinking and context awareness**

Both of these Claude API features shape what happens during a multi-step tool loop, and both can take effect without a dedicated switch. They do different jobs under different conditions.

| | Interleaved thinking | Context awareness |
|---|---|---|
| Purpose | Lets Claude think between tool calls, including after tool results arrive | Lets the model track its remaining context window through a conversation |
| When it applies | Automatically with adaptive thinking; with manual extended thinking it depends on the model | Only on Claude Sonnet 4.5 and Claude Haiku 4.5 |
| Your part | Use adaptive thinking, or check the model's support under manual extended thinking | None: nothing to enable and no tags to send |

Interleaved thinking changes the timing of reasoning. When it is not enabled, a model such as Claude Haiku 4.5 answers a returned tool result with plain text and waits for the next `user` message before thinking again. When it is enabled, the model can reason about a result as soon as it receives one. Adaptive thinking, the mode in which Claude sets its own thinking allocation dynamically, brings interleaving along with it.

Context awareness changes what the model knows about its space. Claude Sonnet 4.5 and Claude Haiku 4.5 can pace a long-running task against the room that is actually left instead of guessing at a token count. The information reaches them through tags that the API injects.

So the first feature follows from the thinking mode of the request, and the second follows purely from which model is called. Note that Claude Sonnet 4.5 is retired on Anthropic-operated platforms, while partner-operated platforms follow their own retirement schedules.